**I routinely optimize SVGs before embedding them. Anything to watch for when Claude does that with `@ebi-gene-expression-group/anatomogram`?**

Protect the IDs. The anatomogram illustrations come with UBERON ontology IDs embedded, and those identifiers are how the app targets individual anatomical elements. Optimization strips them unless you say otherwise, so your prompt to Claude should ask for this setting when optimizing:

```
cleanupIds: false
```

Include the reason as well, for example "set cleanupIds: false when optimizing (the UBERON IDs are how you target elements)". It's best to state this in your first prompt, because a known quirk mentioned upfront saves Claude the rounds it would otherwise spend tracking the problem down.